**Annotated Request: What One cURL Call Decides and What It Leaves Open**

The command below reads one hour of the Compliance API Activity Feed.

```bash
curl --fail-with-body -sS -G \
  "https://api.anthropic.com/v1/compliance/activities" \
  -H "x-api-key: $ANTHROPIC_COMPLIANCE_ACCESS_KEY" \
  -H "anthropic-version: 2026-10-21" \
  --data-urlencode "created_at.gte=2026-04-20T07:00:00Z" \
  --data-urlencode "created_at.lt=2026-04-20T08:00:00Z" \
  --data-urlencode "limit=5000"
```

**The path.** Activities are read from `/v1/compliance/activities`.

**The headers.** `x-api-key` carries the Compliance Access Key from an environment variable, and the key needs the `read:compliance_activities` scope. `anthropic-version` is set to `2026-10-21`.

**The query parameters.** `created_at.gte` and `created_at.lt` mark the start and end of the range on April 20, 2026, and `limit=5000` asks for the largest page allowed.

**What the call decides.** The pair of time bounds identifies it as window polling, one of two ways to consume the feed. The other is cursor-driven incremental reading, in which the client saves a cursor from one response and supplies it on the next request. Switching between them would not alter the records, since both patterns return identical `Activity` objects. It would alter only what the client has to persist between calls.

**What the call leaves open.** Feed consumption is one of three design choices in a production Compliance API integration, and all three are independent of the endpoints themselves. Nothing in this command says how the returned activities will be correlated with a security information and event management (SIEM) system. It also does not say where long-term copies of activity and content will live. A team that has this request working has settled its consumption pattern and still has those two decisions to make.